**I have a session ID from my logs and it's a multiagent run. How do I locate it in the Console and see how the threads line up?**

Go to the Console sidebar, then **Managed Agents**, then **Sessions** (Developers and Admins only). The session list in Claude Managed Agents can be searched by ID, so paste yours in. The list shows each session's ID, name, status, agent, tokens in and out, and cost. When you don't have an ID, narrow the list with the status or created filters.

For the thread question, the viewer has a timeline minimap. In multiagent sessions it draws one lane per thread, so each thread's activity has its own row on the timeline.